An omitted `effort` has two possible outcomes when an agent update in Claude Managed Agents (beta) supplies `model`, and the model `id` decides between them. With the same `id` as before, the stored effort level stays as it is. With a different `id`, effort resets to the default of the new model. No other field of the `model` object behaves this way: the rest, `inference_geo` included, are dropped when the update leaves them out.